An IT administrator at a school district is adding new teachers to Zoom from a spreadsheet. Some rows are rejected as invalid, and others are rejected as clashing with something that is already there.

These are two different Zoom REST API statuses, according to the common-errors reference in the partner-built Zoom plugin from Anthropic's knowledge-work-plugins repository. A `400 Bad Request` means the request itself is invalid. Its common causes are missing required fields, invalid JSON or validation errors, and the fix is to check the request body format and the required fields.

A `409 Conflict` means a resource conflict. The reference gives two common causes: an email that already exists, or a duplicate operation. Its solution is to use unique identifiers. For the `400` rows, the administrator inspects the body she sent. For the `409` rows, she looks for emails that are already registered or submitted twice.